A bakery owner named Hannah is hiring her first wholesale manager. She can list daily tasks easily, but applicants keep asking what doing well in the job would actually mean. The Job Post Structure Guide in the job-post-builder skill of Anthropic's Small Business plugin has a section for that question, called About the Role. It is one paragraph describing what success looks like 12 months in. The guide frames it as a question: what will this person have built, shipped, or changed? For Hannah, that means writing down where her wholesale business should stand a year after the hire starts, and what the manager will have done to get it there. The guide's reason for the paragraph is that it grounds the responsibilities that follow in the next section, What You'll Do.